**Q: Must I run my own JSON parser on replies from a Claude message thread? Backend is Python, a second service is TypeScript.**

You don't have to. Both the Python and TypeScript SDKs give the message thread helper a method for this: call `thread.parse(...)` and you get the turn's structured output already parsed.

The format it parses against is the one you supplied when you created the helper. It isn't something a later turn can replace, so every `thread.parse(...)` call on that thread works with the same format.

As background, message threads are in beta on the Claude Messages API. The server keeps the conversation for a short time, so later requests carry only new messages, and the helper attaches the `message-threads-2026-08-12` beta header to each request that uses the thread.